**Q: If my support agent's context gets compacted, everything is still in there in shorter form, isn't it?**

No, some of it is gone. Context compaction replaces the conversation history with a summary, and summaries inherently compress or omit details. The Claude Cookbook's ticket-processing example (November 2025), which uses `compaction_control` with `tool_runner` in the Anthropic Python SDK, shows the split.

Retained: ticket IDs, categories, priorities, teams, outcomes and progress status.

Lost: full knowledge base article text, complete drafted response text and detailed classification reasoning.

For a ticket queue this is usually acceptable, since later work needs the completion records and can do without every article. Avoid compaction for tasks that require a full audit trail, or where each step depends on exact details from all previous steps.